**Comparison: how four companies set up their Claude Opus 4.6 tests**

Harvey, bolt.new, Shopify and Lovable each had access to Claude Opus 4.6 before its public launch. Anthropic's February 9, 2026 article on that period shows that each company organized its testing differently.

| Company | How it tested Claude Opus 4.6 |
|---|---|
| Harvey | Its research team brought in experienced lawyers to try legal tasks while the model also ran through BigLaw Bench, Harvey's benchmark for real-world legal work. |
| bolt.new | It paired hands-on stress testing with an automated eval platform covering build quality, bug fixing, codebase understanding and design aesthetics. |
| Shopify | Its engineers fed the model into iterative planning loops that they had already built around Claude. |
| Lovable | It ran design benchmarks and complex task evals on one track and "vibe checks" on another. |

A vibe check, in Lovable's usage, is a session in which engineers build apps with the new model to feel where it is stronger and where it breaks. The benchmarks and evals gave Lovable the structured picture.

bolt.new added a safeguard against testers influencing one another. The team opened a dedicated Slack channel and deliberately held back from sharing impressions early so that nobody would bias anyone else.

Harvey, bolt.new and Lovable each combined scored evaluation with hands-on use, which matches what Anthropic said early-access teams watch for: how a model scores on their benchmarks and how it feels in practice. Anthropic said that both matter and that they don't always tell the same story. It also identified one instinct common to all the approaches, which was to throw the hardest problems at the model first.